Text highlighted with the mouse in Claude Code's fullscreen mode began surviving an interrupt or a dismissal as of version 2.1.234, released on August 17, 2026. Earlier, the key used for those actions also wiped the selection. The key in question is Esc, which kept its usual interrupt and dismiss roles and lost only the clearing effect.